`StructuredOutput` calls should be skipped by any Claude Agent SDK application that shows or logs tool calls. Claude Code adds this tool when `outputFormat` (TypeScript) or `output_format` (Python) is set, and hiding it keeps the mechanism from looking like a step the agent chose. The `tool_use` block can be filtered by name. The matching `tool_result` block cannot, because it carries no tool name, only the `tool_use_id` of the call it answers. The application compares that value with the `id` of each call it skipped.